Publishing a claims-summary add-on for Claude, a developer at a pet insurer sees conflict responses that sometimes carry a code and sometimes do not.

In the Plugins API for Claude Enterprise organizations, `POST /v1/organizations/plugins` reports plugin name conflicts with `409` in two forms.

`plugin_name_taken` means the name exists in that marketplace. If an earlier attempt might have created the plugin, he first finds out whether that upload was stored. He uploads a version to `details.plugin_id` only if it is the plugin he meant to update, because someone else might have made it. Otherwise, or when that field is absent, he changes the manifest `name`.

A `409` with no `error_code` means a same-name upload to that marketplace is in progress, or a plugin that the API does not list holds the name. He retries with backoff, and changes the manifest `name` if it persists beyond a few minutes.